Most of an SAPUI5 app's cleanup is finished, and consultant Amara is down to two kinds of linter findings: some about the parameters used to bootstrap the app, and some about CSP. She is looking for a command aimed at each. UI5 Modernization, a claude.com marketplace plugin for modernizing SAPUI5 and OpenUI5 applications, offers a skill for both among its 19 specialized fix skills.

For CSP compliance she invokes:

```
/fix-csp-compliance
```

For bootstrap parameter updates she invokes:

```
/fix-bootstrap-params
```

The skills suit her case because each targets a specific UI5 linter rule category and uses the UI5 linter for both detection and verification. The plugin requires a UI5 project with `ui5.yaml` and a clean git working directory, so she makes sure that no uncommitted changes remain.